**Q: Which Claude for M365 span shows what the model did to a workbook or document? And is it always nested under the model call?**

`agent.tool_execution` is the primary record of what the model did to the document. It has SpanKind `INTERNAL`, and there is at most one per tool call.

Its parent varies. It is the `agent.stream` span of the model call that requested the tool, or `agent.query`, the turn's root span, when the tool starts after that model call has ended. A PowerPoint slide worker's call is the exception: its parent is the `delegate_slides` span.

These spans go to a custom OpenTelemetry collector, available to Claude Enterprise organizations and to direct-provider deployments on Amazon Bedrock, Google Cloud Vertex AI, Microsoft Foundry, or an LLM gateway.